**Q: Which OpenTelemetry spans does the `anthropic` Python package itself generate?**

Two types, both created inside your process. Each request the SDK sends gets a span of kind CLIENT. Each tool that the SDK's tool-runner helper executes gets a span of kind INTERNAL. In a tool-runner loop you therefore see CLIENT spans for the requests to Claude and INTERNAL spans for the tool executions.

Work that happens on Anthropic's side, such as a server-side tool like `web_search`, is covered by separate spans that the Claude API emits, not by the package. SDK spans reach you through an OTel exporter that you configure. This tracing was in beta as of October 13, 2026, so names and attributes can change between versions.